**Q: With the Build with WordPress plugin, I gather I can just describe my project to Claude and not pick which skill to run. True?**

True. The usage instructions for Build with WordPress, a plugin in the Claude plugin marketplace on claude.com, read: "Ask Claude to build WordPress projects and the right skills activate automatically." The plugin's skills, which include ones for WooCommerce and Jetpack, come into play based on what you ask for, so your part is to state the WordPress work you want done. The sample requests in the listing are ordinary sentences, such as "I need a custom block that displays team member cards," which names no skill at all.